A developer building a check-in kiosk for a dental practice shows only each patient's name and date of birth. The FHIR server sends back full records, and she wants it to send just the parts her screen uses.

Two search modifiers in the pagination reference of the fhir-developer skill, from Anthropic's Claude for Healthcare plugin, address this. A search modifier is a query parameter that changes how results come back. `_elements` returns only the specified fields, so her kiosk can request exactly its two values:

```
_elements=name,birthDate
```

`_summary` returns a summary view instead of a list of fields she names:

```
_summary=true
```

Since she knows which two fields she needs, `_elements` is the modifier that matches her case.